**Is there a Palo Alto Networks security plugin for Claude Code, and what does it do?**

Yes. Cortex AppSec (Palo Alto Networks) is a Claude Code plugin listed in the Claude plugin marketplace. The listing describes it this way: "Shift security left in Claude Code with real-time SAST guardrails and supply chain package risk enrichment powered by Cortex AppSec."

That description makes two claims about capability. One is guardrails based on SAST, short for static application security testing, which the listing says work in real time. The other is enrichment with risk information about supply chain packages. The listing names Cortex AppSec as what powers the plugin.